**`PSParser::Tokenize` as a parse check in claude-for-msft-365-install**

`[System.Management.Automation.PSParser]::Tokenize` is the call at the centre of the PowerShell parse check in the `verify` skill of Anthropic's claude-for-msft-365-install plugin. It receives the raw contents of `clear-addin-cache.ps1` and a reference to the variable `$e`, which holds the errors. When `$e.Count` is non-zero, the check prints each error's message. Otherwise it prints `parse ok`.

```powershell
$e = $null
[System.Management.Automation.PSParser]::Tokenize(
  (Get-Content -Raw .\clear-addin-cache.ps1), [ref]$e) | Out-Null
if ($e.Count) { $e | ForEach-Object { $_.Message } } else { 'parse ok' }
```